**Q: Turned on prompt caching in Claude. Will my very first call already benefit from it?**

No. The first request has nothing to read yet, so its job is to fill the cache. Claude processes that initial request and writes the resulting work to the cache. The benefit arrives on follow-up requests, which read the previously processed work from the cache and don't reprocess it.

Picture sending a long document with "Please summarize this." Call one writes the work done on that content to the cache. Call two, which repeats the same content and perhaps adds a new instruction after it, reads that work back. You can watch this in the response's `usage`, which includes `cache_creation_input_tokens` and `cache_read_input_tokens`.